**Is there a verbose switch for Anthropic's Java SDK? Ideally something I can flip without recompiling.**

There is an environment variable, `ANTHROPIC_LOG`. Setting it turns on the SDK's logging, including request and response detail, which helps when you debug the beta tool runner (the SDK helper that loops over Claude's tool calls).

```bash
# Log at info level
export ANTHROPIC_LOG=info

# Log at debug level for more verbose output
export ANTHROPIC_LOG=debug
```

Java, Python, and TypeScript are the three SDKs that read it. The Go, Ruby, C#, and PHP SDKs ignore the variable. One limit matters for Java: the SDK doesn't log a failed tool, so exceptions still need to be caught and logged inside your tool function.